**Q: Claude Code on a Mac, sandbox on. My tests need to talk to a service on localhost. Is there a setting to permit only that port?**

Yes, the setting is `sandbox.network.allowLocalPorts`. Claude Code 2.1.352 (December 17, 2026) added it to let sandboxed commands, meaning commands that Claude Code runs inside its sandbox, connect to specific localhost ports. Because it works on specific ports, you can permit the one that your tests need.

Keep the platform in mind: the release added `sandbox.network.allowLocalPorts` for sandboxed commands on macOS. Your Mac qualifies, provided that `claude --version` reports 2.1.352 or later.